A model judge screened Anthropic's SWE-bench Pro subset for recall, meaning a model reproducing parts of a public task from training, and found strong signs of it on some problems. Anthropic then recounted its Claude comparisons of prompt caching, model choice, effort, model upgrades and re-run policies without those problems. Every comparison kept its direction and every tie held. Score gaps shifted by less than 2 points, and no cost ratio changed by more than 11% of its value. Models might also have seen the unflagged problems, so an effect of recall remains possible.